The Timebase Historian plugin in the Claude marketplace is made up of one component called Historian and six skills. Its listing labels the Historian component "Sends data to another service." The six skills are named `analyze-history`, `connect`, `find-tags`, `manage-tags`, `tag-naming` and `write-values`. All seven items appear on the listing under the heading "What's included."